An indie game developer heading to Code w/ Claude 2026 Tokyo had three aims for the day: hear some talks, see something demonstrated, and bring along a question of her own. She needed to know which of these took planning.

The agenda offered talks on two tracks, the Founder stage and the Builder stage, plus a workshop, "Tool, skill, or subagent? Decomposing an agent that outgrew its prompt," led by Karan Sampath of Anthropic at 14:00 – 14:45 Japan Standard Time. Demos and office hours both ran all day, but attendees reached them differently. For a demo, she could simply drop by between sessions. Office hours called for signing up in advance, so that was the item to arrange ahead of time. She could then fit demos into the gaps around talks such as Rye Smith's Founder stage session on his football management game, Manager 11.